After copying a teammate's shell profile, Sofia gets a 400 error on her Claude Code requests to Amazon Bedrock. The profile sets `ANTHROPIC_BEDROCK_REGION_PREFIX` to `au`, her account has no `au.` inference profiles enabled, and Claude Code can't list the profiles in her account.

That combination explains the error. On the Invoke API, Claude Code prefers one cross-region inference profile prefix, taken from the AWS region or from that variable. When profile discovery is unavailable, it applies the prefix without checking availability. If the account lacks enabled inference profiles under that prefix, requests fail with a 400.

Sofia can set the variable to a prefix her account does have enabled. If that is `global.`, in Bash or Zsh:

```bash
export ANTHROPIC_BEDROCK_REGION_PREFIX=global
```